**Q: Name lookups fail from my Claude Managed Agents sandbox pods on a GKE Standard cluster with kube-dns and NodeLocal DNSCache. What's going on?**

On a kube-dns cluster with the cache, DNS queries from gVisor pods to the kube-dns ClusterIP are dropped, because GKE Sandbox does not support the cache's node-level interception. Each sandbox is a gVisor pod, so its queries are affected.

Set `gke.dns: nodeLocalCache` in the `cma-sandboxes` Helm chart's settings. That points the sandboxes at the cluster's `kube-dns-upstream` Service instead. Get the Service's address with:

```sh
kubectl -n kube-system get svc kube-dns-upstream -o jsonpath='{.spec.clusterIP}'
```

Put the printed address in `gke.kubeDnsUpstreamIP`; the chart refuses `nodeLocalCache` without it. The sandboxes then get that nameserver along with the cluster's usual search list.